In one authentication path for Claude in Amazon Bedrock, Bedrock itself assumes a role for the developer at the time of the API call. Setup falls to an AWS administrator, who provisions that role and gives developers `iam:PassRole` on its ARN. The path is the Bedrock service role with AWS-managed keys. Of the three paths on `bedrock-mantle`, it is recommended as the most secure option for long-lived access.